Each customer that an app owner wants to link for billing needs a record in the owner's own organization, so the owner creates a user profile, with an ID like `uprof_…`. Linking then ties the customer's Claude organization to that profile. All of this belongs to Claude Platform OAuth, a Beta Service governed by the developer's agreement with Anthropic and the Service Specific Terms. Its behavior, parameters and endpoints may change, and production use might not be appropriate. The record that linking produces is the connection, whose `connection_id` looks like `ocon_…`.